Can a request choose US-only inference no matter how it reaches Claude? Not through the OpenAI SDK compatibility endpoint, which lacks the per-request control. The first-party Claude API offers it, and so do Claude Platform on AWS and Claude Models on Google Cloud (Anthropic managed). On those three, a Messages API call to a Claude 4.6 or later model names its geography, `"us"` or `"global"`, in the `inference_geo` parameter.